Elena manages the office of a small architecture practice that also fields client queries. The firm's mail and shared files both live with Microsoft, and she wants to know what a Claude support plugin offers for each.

The Customer Support plugin in anthropics/knowledge-work-plugins names the same included server twice. Microsoft 365 is the server for the email category, whose placeholder is `~~email`, and also for the cloud storage category, whose placeholder is `~~cloud storage`. A placeholder marks whichever tool the user connects in that category.

Neither category has any other options listed, unlike the plugin's five remaining categories, which each name at least one alternative. The plugin's general rule still says that `.mcp.json` pre-configures specific MCP servers but any MCP server in a category works. For Elena's firm, the included Microsoft 365 server matches both mail and files.